Raw data in the Zoom Meeting SDK varies in availability by platform. For that topic, the Zoom plugin for Claude in Anthropic's knowledge-work-plugins repository says to always ask for the platform and SDK variant, and whether the developer is using raw-data APIs supported on that platform. When starting raw recording fails for a permission-related reason, its reference says to confirm the required entitlements or features and to confirm app permissions and OS permissions.